Negotiated increases in compensation were reported for 25% of beta testers of an AI support tool for domestic workers, and 93% of those testers acted on the advice it gave. Both figures describe the beta group, and Anthropic published them in a customer Q&A with the National Domestic Workers Alliance. The tool they tested was Ask Aya, which is built on Claude.